A lawyer embedded with an app team gets questions of very different sizes. A designer pings her with a one-line worry, a product manager needs sign-off work on a major release, and a copywriter sends over ad text.

The product-legal plugin in Anthropic's Claude for Legal repository has a command for each. `/product-legal:is-this-a-problem` gives a fast answer to quick questions such as the designer's. `/product-legal:launch-review` runs a full launch review against framework and calibration. `/product-legal:marketing-claims-review` reviews marketing copy for claims that need work.

Setup happens through `/product-legal:cold-start-interview`, which connects the launch tracker and learns calibration; calibration is one of the two things the launch review is measured against. Even the fast answer counts as a draft for attorney review, not legal advice, so she checks it before replying to the designer.